**Retrospective: two federation rules, two different lifetimes**

*Observation.* An audit of our Workload Identity Federation (WIF) setup for the Claude API found two similar federation rules with different settings. A federation rule maps JWTs from a registered identity provider to a service account and sets the scope and lifetime of the Anthropic token it mints. One rule had `token_lifetime_seconds` at 600 and the other at 3,600, and nobody remembered choosing either number.

*Cause.* The rules were created by different routes. The first came from the **Connect workload** wizard at `platform.claude.com/keys/workload-identity` in the Claude Console. That wizard has you choose the identity provider, fill in the issuer configuration, the JWT match conditions and names for the service account and rule, optionally verify the issuer, and finally test the connection. It creates the issuer, service account and rule in one flow, and it prefills `token_lifetime_seconds=600` and `oauth_scope=workspace:developer`. Our admin accepted both.

The second rule was created by a script using the Admin API, which manages the same resources programmatically. The request left out `token_lifetime_seconds`, so the API applied its default of 3,600 seconds.

*Actions.*

1. Scripts now state `token_lifetime_seconds` explicitly.
2. Admins using the wizard review the prefilled lifetime and scope, since both can be adjusted to suit the workload.
3. We stopped treating lifetime as our whole defense. Short-lived tokens reduce the harm of a leak, yet federation is no stronger than the identity provider signing the JWT, and it is not a complete security solution alone. We enabled that provider's audit logging, conditional access and workload identity binding.